**Collecting finished blocks across responses**

Two Claude API responses can add up to one assistant turn when an application gathers the complete blocks that each one returned. For example, a `thinking` block that closed before a pause is taken from the earlier response, while the `text` block that was cut off is taken, in full, from the later one. Building a turn this way is part of Resumable Messages, a feature in beta.